An office manager wants Claude to work with the team's Microsoft 365 data and asks the IT contractor to set it up. The contractor has a tight outbound allowlist for Claude Desktop on third-party (3P) and assumes that only Microsoft addresses are involved.

The feature for this job is the remote Microsoft 365 connector, and it adds a connection to Anthropic. The app connects to a connector service that Anthropic hosts. The host is the one in the `url` of the connector's entry, which is `microsoft365.mcp.claude.com` in the setup steps.

Before rollout, the contractor should read the `url` value in the entry and make sure that devices can reach that host. Because the connector is an optional feature, turning it on also means that the minimal egress of a deployment with all six Anthropic connections off no longer describes these devices.